An events producer, Olu, wants to register tomorrow's client briefing with his dashboard today, so that arrivals get added to a record that already exists. In the Zoom plugin's meeting dashboard example (anthropics/knowledge-work-plugins), calling `GET /api/meetings/:meetingId` does that. It fetches the details from Zoom and stores them:

```javascript
meetings.set(meetingId, {
  ...details,
  participants: [],
  events: [],
  tracking_status: 'active'
});
```

The two arrays begin empty because later webhook events, the notifications Zoom sends during the meeting, update the record. If the fetch fails, the route passes along the upstream error's HTTP status and falls back to 500 when there is none:

```javascript
res.status(error.response?.status || 500).json({
  success: false,
  error: error.message
});
```

A 404 from Zoom, which indicates an invalid meeting ID, would reach Olu as a 404.